**Q: How do I limit Claude Code so people can only pick Sonnet or Haiku?**

Set `availableModels`, an array of model aliases or IDs:

```json
{
  "availableModels": ["sonnet", "haiku"]
}
```

The list restricts which models users can select for the main session, subagents, skills and the advisor. When the key is unset, which is the default, every model is available. Deploy it in managed settings to enforce it for an organization.

There is one gap to close. Under the default prefix matching, the Default option can still resolve to a model that isn't on your list. To restrict the Default option as well, use the `enforceAvailableModels` setting.